A launch date that slips repeatedly with no explicit re-scoping is one indication that a project's scope is creeping outward. Four others are stakeholders who add requirements and remove none, new requirements arriving after the spec's approval, "small" additions piling up into a significantly larger project, and a team building features that no user requested, on the reasoning of "while we're at it...". These five signs of scope creep are the ones listed by the write-spec skill in Anthropic's product-management plugin.